A price tracker for public storefronts needs a count of product cards on each page. The developer's homemade script runner wraps code in a function and expects it to end with `return`.

The browser use tool (`browser_toolset_20260801`) has an operation for in-page scripting, the `javascript_exec` member, and its convention is different. It runs the code in its `text` input in the page's context and returns the value of the last expression as text. Claude writes an expression and leaves out any `return` statement, for example:

```js
document.querySelectorAll(".product-card").length
```

The application's executor evaluates this in the page and sends back the resulting value as text. The member is disabled by default and is enabled with `"configs": {"javascript_exec": {"enabled": true}}`. Because the code gets the page's full privileges, it belongs only in sessions that hold no credentials.